Threat levels in asset-comps, a skill in Anthropic's anthropics/life-sciences repository, run from 1, the highest priority for research, to 4. When a competitor fits more than one level, it gets the highest one that its target, mechanism class or stage reaches. The criterion "ahead of the subject asset" (the drug being analyzed) applies only to programs with the same target or mechanism class. Withdrawn, discontinued or failed programs are an exception: whatever their target or stage, they are never Level 1. They sit at Level 4, or at Level 2 if their failure bears directly on the subject asset.